An operations manager starts the day with records that do not match, a shared mailbox full of messages and statements that need checking. His small team cannot chase everything, and he asks what could be delegated. Anthropic's guide "The AI investment firm" covers this in the middle-office operations seat. Claude takes on break investigation, inboxes and statement checks. Deciding which breaks matter stays with the team. The arrangement matches Anthropic's broader claim in the guide that Claude can take on routine work while people focus on work requiring judgment. In practice, Claude investigates the breaks, works the inboxes and checks the statements, and the manager's team decides which breaks are important.